**Got an Agentforce session id. Which Agentforce ADLC skill traces that one session?**

Use `agentforce-d360-analyze`. In the Agentforce ADLC plugin from the Claude marketplace, this skill gives a Data Cloud 360° view of a single Agentforce session. It is meant to trigger when a user asks to trace, inspect, summarize or describe a specific session and identifies it by session id. An Agent Session UUID, shown in the listing in the form `019d…`, is one such id. The scope is one named session, so a request like "summarize this session" with the id attached fits the trigger.